**"We're paying, so our BAA covers it" is a wrong assumption**

A customer might expect its business associate agreement (BAA) with Anthropic to follow any Claude usage that it pays for. It doesn't when another company's app sends the requests and bills them to the customer, because they run in the app operator's organization. The customer's zero data retention (ZDR), customer-managed encryption keys (CMEK), and IP allowlist are equally inactive there. For that reason, don't offer this arrangement, the beta Claude Platform OAuth feature called Linked billing, where HIPAA, FERPA, or CMEK coverage is needed for the usage.